Noor's checkout page is slow. She has two specialized helpers defined in Claude Code, one that reviews code and one that optimizes it, and she has been copying the first one's findings into a prompt for the second.

Chaining subagents removes the copying. A subagent is a specialized assistant with its own context window, and for multi-step workflows Claude can use several in sequence. Each subagent completes its task and returns its results to Claude, which then passes the relevant context to the next subagent.

With her subagents named `code-reviewer` and `optimizer`, Noor writes one request:

```text
Use the code-reviewer subagent to find performance issues, then use the optimizer subagent to fix them
```

Claude runs the review first, receives the performance issues, and hands the relevant ones to the optimizer for the fix.